**We rolled out a marketplace allowlist, and now the plugins in people's `.claude/skills/` folders stopped loading in Claude Code. I thought the list only touched marketplaces?**

It reaches those too. Any `strictKnownMarketplaces` allowlist, even an empty one, stops Claude Code loading `@skills-dir` plugins, the ones that load from `~/.claude/skills/` or a project's `.claude/skills/` directory. Both locations are affected.

To keep loading them, add a `skills-dir` entry to the list in your managed settings and leave `strictPluginOnlyCustomization` unset:

```json
{
  "strictKnownMarketplaces": [
    { "source": "github", "repo": "acme-corp/approved-plugins" },
    { "source": "skills-dir" }
  ]
}
```

The entry takes no other fields, and it has meaning only in `strictKnownMarketplaces` and `blockedMarketplaces`.